**Max vs. Ultra for Claude Cowork: what's the difference?**

Max costs $100 per month and Ultra costs $200 per month. Both include Claude Cowork, in which Claude takes a goal and carries out the work across your files and tools. Anthropic positions Max for everyday use on longer, more complex tasks. Ultra includes even more Cowork, and Anthropic calls it best for power users who hand off work throughout the day. On either plan, usage limits apply and the listed price leaves out applicable tax. Anthropic also says that price and plans are subject to change at its discretion.